The Fireflies connector for Claude works with a user's existing Fireflies permissions. Claude sees only the meetings that the user can already access, so connecting does not reveal any other meetings to it. A separate limit concerns features: some of the connector's tools depend on which Fireflies plan the user has.